**Where does /build-dashboard stop being practical? I have one table of 40,000 rows and another of 250,000.**

The 40,000-row table works after aggregation, and the 250,000-row table is past the limit. The `/build-dashboard` skill in Anthropic's Data Analyst plugin produces a self-contained HTML file that runs in the browser, and its data size guidelines cover both cases.

For 10,000 to 100,000 rows, the guideline is to pre-aggregate server-side and embed only the aggregated data, so the raw 40,000 rows stay out of the file. For more than 100,000 rows, the skill says the data is "Not suitable for client-side dashboard" and advises using a BI (business intelligence) tool or paginating instead.